**Q: I already run evaluations on my Claude prompt and get a score for each output. I want to add examples, but where do I find good ones?**

Your evaluation results are a good place to look. Go through the report, find the responses that scored 10 (or whatever your highest available score is), and use those input/output pairs as examples in the prompt. Suppose your report lists meal plan test cases, each with its criteria, Claude's output and a score, and one row scored 10 while another scored 8. Take the row that scored 10. Using top-scoring pairs helps Claude understand what "perfect" output looks like for your specific use case.